**Q: I gave Claude Code a link, and all it told me was that the page redirects somewhere else. I expected it to follow redirects the way a browser does. What now?**

Ask Claude to fetch the new URL. WebFetch, the Claude Code tool that looks things up on web pages, treats a change of host specially. When a redirect changes the host by more than adding or dropping `www.`, WebFetch returns the new URL and no page content.

For example, a redirect from `example.com` to `docs.example.com` goes beyond a `www.` change, so Claude receives only the destination address. A redirect from `example.com` to `www.example.com` doesn't meet that condition. A follow-up such as "fetch the URL that the redirect pointed to" sends WebFetch to the new address.